**Q: How do I create an extra calendar with the Zoom Calendar API, and then change or remove it later?**

Send POST `/calendars` (operation ID `Insertcalendar`), which creates a new secondary calendar. The other three operations under the calendars tag use `/calendars/{calId}`, where `calId` identifies the calendar. GET (`Getcalendar`) retrieves it, PATCH (`Patchcalendar`) updates it, and DELETE (`Deletecalendar`) deletes a calendar owned by a user.

```
POST   /calendars           Insertcalendar
GET    /calendars/{calId}   Getcalendar
PATCH  /calendars/{calId}   Patchcalendar
DELETE /calendars/{calId}   Deletecalendar
```

These four operations are listed in the Calendar reference of the partner-built Zoom plugin in the anthropics/knowledge-work-plugins repository, with `https://api.zoom.us/v2` as the base URL.